**Q: Tried `{"mode": "dcr", "scope": "..."}` for a remote MCP server in Claude Desktop on 3P. I want auto-registration plus custom scopes. Correct syntax?**

Drop the `mode` member. In a `managedMcpServers` entry, `{"mode": "dcr"}` selects dynamic client registration, where the app registers an OAuth client automatically, and it takes no other member. The plain way to write it is:

```json
"oauth": true
```

To register automatically with scopes of your choice, write an `oauth` object that sets any of `scope`, `appendOfflineAccess` and `additionalRedirectReferrerHosts`, and nothing else:

```json
"oauth": {
  "scope": "<your scopes>"
}
```

Stick to those three members. If the object sets another member, such as `clientSecret`, without a `clientId`, the app drops the entry.